**As a conversation piles up old reasoning, should I keep raising `max_tokens` to leave room for it?**

No. On the Claude API, the only thinking that counts toward `max_tokens` is the thinking generated by the current request. That thinking is billed as output and also uses the context window. Thinking you send back, whether from earlier requests of the turn in progress or from earlier turns, never counts toward `max_tokens`.

Size `max_tokens` for the new thinking and answer that this request will produce. The limit that old reasoning presses on is the context window: blocks the model keeps take up space there and are billed as input. Token counting lets you measure the conversation before sending it.